**Q: I read a flagged message with the Safety Cases API and the text is just null. Is my parser broken?**

A `null` there is how the API signals that Anthropic can't return the message's text. In that situation `details.content` is `null`, and `details.model` may be `null` as well, so your code should tolerate both. The explanation is in `details.content_unavailable_reason.type`, which takes one of these values:

* `not_captured`, meaning that no copy of the message was stored.
* `stored_copy_unavailable`, meaning that Anthropic can't return the copy it stored.

With either value, investigate the message using your own logs, where logged message IDs come in.